Halfway through a session with a contract-manufacturing quote assistant, the buyer asks for a full cost breakdown. The conversation already holds a cached parts catalog, and the developer wants Claude Sonnet 5.5 to work harder on this turn without losing it.

The Messages API offers two ways to change effort, the level of work Claude puts into a response, and the prompt cache decides between them. A per-message change, made with a `system` message in `messages`, keeps the cache on a model that supports it. A new top-level `output_config.effort` on the next request can invalidate all or part of the cache.

Claude Sonnet 5.5 supports the per-message route on supported platforms, so it fits here. Use adaptive thinking with it: under `thinking: {"type": "between_tools"}`, a per-message `output_config.effort` at a different level returns a 400 error.